**Q: Tried an IPv6 literal, then an internal DNS name, as our Inference hooks URL. Two different test errors. Why?**

**Test connection** in Claude Enterprise Inference hooks reports these cases separately. "Private or internal IP" is about the host as written in the URL: it appears when that host is a private or internal IP address, an IPv6 address, or `localhost`. Your IPv6 literal falls here.

A hostname that resolves to a private address gets "Transport error" instead. That result is broader, since it also covers failures in DNS resolution, the TLS handshake, or the connection itself, so check those too if your name turns out not to point at a private address. Either way, the AI security server that returns your verdicts has to sit on a publicly routable host.